`PM-INC-2005.md` is a test fixture in the GitHub repository anthropics/oncall-kit, the On-Call Kit, stored at `test-fixtures/corpus/postmortems/PM-INC-2005.md`. Its title is "Postmortem: INC-2005 silent coverage loss (FICTIONAL)". A postmortem is a write-up of an incident after it ends, and this one is invented sample data, with no real incident behind it. The made-up scenario has pipelines staying green while 9% of tests silently stopped running for 3 days, until a developer noticed.